**What should I log for each incoming Zoom Team Chat webhook?**

Log the event name, the time, the account and the user. That is the recommendation in the Team Chat webhook guide of the partner-built Zoom plugin for Claude, which lists logging webhook activity among its best practices. Its example pulls `event` and `payload` from the request body, prints the event name, and attaches an ISO timestamp from `new Date().toISOString()` along with `payload.accountId` and `payload.userId`. The log call comes before the event is handled:

```javascript
app.post('/webhook', (req, res) => {
  const { event, payload } = req.body;
  
  console.log(`[Webhook] ${event}`, {
    timestamp: new Date().toISOString(),
    accountId: payload.accountId,
    userId: payload.userId
  });
  
  // ... handle event
});
```